Data and features that live in an external service, such as GitHub, need some interface before an application built on Claude can use them. One kind of component sits in front of such a service and presents what it offers in a standard form, as tools, prompts and resources. The Model Context Protocol (MCP) calls this component an MCP Server.